To stop OpenAPI-generated servers from bloating context, Claude Code set a 2KB cap on MCP tool descriptions and server instructions. It also addressed the case where the same MCP server is set up twice, once locally and once through a claude.ai connector: the duplicates are reduced to one, with the local configuration taking precedence. Both behaviors date from Claude Code 2.1.84.